The feature-risk-assessment skill in Anthropic's `product-legal` plugin presents 2-3 realistic paths using this table template:

```markdown
| Option | Description | Risk reduction | Cost |
|---|---|---|---|
| A: Ship as designed | [current plan] | None | None |
| B: Ship with [mitigation] | [change] | [how much] | [eng effort, timeline, UX] |
| C: Don't ship [component] | [scope cut] | [how much] | [product impact] |
```

It then picks one option and explains why, what risk remains, why that is acceptable and who accepts it. Should the answer be "not my call", the assessment names who decides and what that person needs to know.